A crossword-publishing app's developer is trimming a bloated example configuration and wonders which lines cannot be deleted. The file configures the MCP tunnel proxy, the component of MCP tunnels on Claude Platform (research preview) that forwards requests to upstream MCP servers.

Four fields are always required and have no default:

| Field | What it holds |
| --- | --- |
| `listen_addr` | Address and port to listen on |
| `tls.cert_file` | Path to the server TLS certificate |
| `tls.key_file` | Path to the server TLS private key |
| `routes` | Map of subdomain or full hostname to upstream URL |

The first three define the listener, and both TLS fields take file paths. Some other lines must stay under certain conditions: `tunnel_domain` is required when `routes` keys are bare subdomains, and an `https://` upstream needs `upstream.tls.ca_file` or `upstream.tls.include_system_cas`. Settings such as `log_level` and `shutdown_timeout` fall back to defaults.